**Code review: a GKE ServiceAccount manifest for Claude API federation**

The change under review prepares pods on Google Kubernetes Engine (GKE) for Workload Identity Federation (WIF), where a Google-signed identity token is exchanged for a short-lived Claude API access token.

```yaml
apiVersion: v1
kind: ServiceAccount
metadata:
  name: inference-worker
  namespace: prod
  annotations:
    iam.gke.io/gcp-service-account: inference-worker@my-project.iam.gserviceaccount.com
```

**Comment 1: the annotation is correct.** `iam.gke.io/gcp-service-account` binds this Kubernetes ServiceAccount to the Google service account. Please confirm that GKE Workload Identity is enabled on the cluster, since the Google-signed path needs both the cluster feature and the binding.

**Comment 2: confirm the account type and your permissions.** The Google service account has to be user-managed, which rules out the Compute Engine default service account. Whoever does the Anthropic half needs Claude Console permission to create service accounts, federation issuers, and federation rules.

**Comment 3: no GKE-specific issuer is needed.** The description proposes a different Anthropic configuration for GKE. Once the binding exists, the GKE metadata server returns the same kind of token that Cloud Run and Compute Engine workloads receive. The issuer is still `https://accounts.google.com`, and neither the `email` claim nor the fetch URL changes. Use the same Anthropic-side configuration.

**Comment 4: consider a narrower rule.** GKE tokens fetched with `format=full` add `google.compute_engine.project_id`, `google.compute_engine.zone`, and `google.compute_engine.instance_name`. A federation rule's `condition` matcher takes a Common Expression Language (CEL) expression over such claims, for example `claims.google.compute_engine.project_id == "my-project"`. Referencing these claims is how access is limited to a specific cluster or node pool.